**Q: My agent died and all I got was an exit code. No idea why. Does the Claude Agent SDK for TypeScript ever say what actually went wrong with the child process?**

Newer versions do. Version 0.3.211 of the TypeScript SDK improved process-exit errors to include the CLI's stderr output, so that a failed child process reports its actual cause instead of only an exit code. If you see nothing but a code, first check whether your installed version predates 0.3.211. After upgrading, log the full process-exit error, since the CLI's stderr text is part of it and carries the reason for the failure.